Elena, a tenant administrator, compiled a list of commands Claude should never run. During testing, Claude typed one of them into the terminal pane of a coding session, and her list didn't stop it.

In Claude for Government, the **Blocked shell commands** list doesn't cover commands that Claude types into the Code tab's terminal in Claude Desktop, which is the user's own shell. The control that does reach them is **Require approval for each command**, a sub-setting on the **Shell commands** card. It applies to terminal commands in every permission mode, so a user's choice of mode does not remove the prompt. The same sub-setting lets administrators demand a prompt before Claude uses its shell tool. If Elena prefers that Claude not type into the terminal at all, she can turn the tools off with the **Terminal panel tools** card on the Config page.